Two people want Claude to make visuals in their organization's own look. One is an engineer whose company keeps its interface components in React. The other runs communications for a museum and has fonts, colors, and a brand guidelines document. Both ask where to begin.

In Anthropic's Claude Design, what each needs is a design system, which Claude builds with and checks its output against. There are two ways to create one. Creating it with Claude Code works best for organizations with existing React design systems, so that route fits the engineer. Creating it in any conversation with Claude works best for brand design systems with fonts, colors, and brand guidelines, which matches the museum's materials.